**The Containment Escape rule in auto mode**

Containment Escape is a rule that Claude Code 2.1.257 added to auto mode, one of Claude Code's permission modes. It covers three kinds of action: cloud metadata-credential fetches, egress evasion and cross-tenant reach. With the rule in place, auto mode no longer approves these actions automatically. The exception is an environment that marks them as expected.